# Questions and answers on what `anthropic_workspace` reports

**What can be read from the `anthropic_workspace` data source in the Anthropic Terraform provider?**
Ten read-only attributes are available: `id`, `name`, `tags`, `display_color`, `created_at`, `archived_at`, `user_profile_id`, `compartment_id`, `external_key_id` and `data_residency`.

**Which attribute shows the Workspace's customer-managed key?**
That is `external_key_id`, the ID of the customer-managed encryption key (CMEK) configuration used for the Workspace. When it is set, the referenced key encrypts the data stored for the Workspace. An organization must have CMEK enabled to set it, and it creates key configurations with the External Keys API.

**How does `compartment_id` differ from `external_key_id`?**
The `compartment_id` attribute identifies the Workspace's encryption compartment, while `external_key_id` points to a key configuration. The compartment value is used when configuring a key. An AWS KMS key that isn't bound to a user profile references it in the key-policy condition, so that the key is scoped to this compartment.

**Do GCP and Azure keys need the compartment value too?**
They do not. On those two clouds, Anthropic enforces the compartment binding automatically, and the key configuration can leave the value out.

**Where are the permitted inference geos listed?**
They appear in `allowed_inference_geos`, a List of String nested under `data_residency`. The value 'unrestricted' means that all geos are allowed. The data source represents the API value "unrestricted" as a list with one element:

```
["unrestricted"]
```